**Q: Can I put a PDF or picture into a Claude artifact? I figured it was CSVs only.**

It isn't limited to CSVs. An update dated July 17, 2025 on Anthropic's article "Build and share AI-powered apps with Claude" announced: "Upload PDFs, images, and more into your artifact." The article covers Claude-powered artifacts, which are apps built in the Claude app that interact with Claude through an API. CSV uploads appear there as one example, in data analysis apps made by early users, and processing files is listed among the things artifacts can do.